The Zoom plugin's Video SDK Android runbook, a preflight checklist in Anthropic's `anthropics/knowledge-work-plugins` repository, proceeds in a fixed sequence. Its first five steps are confirmations: the integration surface, the required credentials, the lifecycle order, event/state handling, and cleanup plus upgrade posture. The sixth step is a set of quick probes. The seventh is a fast decision tree that maps failure symptoms to causes. The runbook is meant for use before deep debugging of a Zoom Video SDK app on Android.